**Q: I've written plenty of blocking tool loops. For async tools in Claude Managed Agents, which event triggers my tool, and how do I avoid stalling the stream loop?**

The trigger is `agent.custom_tool_use`. That event gives you the call's `name`, `id` and `input`. Start the tool in the background as the event arrives, then carry on: you can send another user message and keep reading the stream. Inside a Python `match event.type:` block:

```python
case "agent.custom_tool_use" if event.name == "deploy":
    threading.Thread(target=deploy, args=(event.id, event.input)).start()
    send_message("While that runs, draft the release note.")
```

`deploy` is your function that runs the tool and sends its result, and `send_message` is your helper that sends a `user.message` event. This code skips checking the call's permission outcome, so limit it to tools on `always_allow`. The session needs async tools turned on, and Managed Agents is in beta.